Reaching Claude on Amazon Bedrock's `bedrock-mantle` endpoint with a bearer token and the standard SDK client means supplying the URL `https://bedrock-mantle.{region}.api.aws/anthropic` and the token; SigV4 isn't supported on this path. TypeScript names the two settings `baseURL` and `apiKey`, while PHP's `Anthropic\Client` uses `baseUrl` and `apiKey`. Go passes `option.WithBaseURL()` and `option.WithAPIKey()` to `anthropic.NewClient()`. Java calls `.baseUrl()` and `.apiKey()` on `AnthropicOkHttpClient.builder()`, and Rust calls `.base_url()` and `.api_key()` on `Client::builder()`. C#'s `AnthropicClient` has `BaseUrl` and `ApiKey`, and Ruby's `Anthropic::Client` accepts `base_url` and `api_key`.